Colleagues at a public aquarium disagree about a date. The dedicated root for Claude's link to the feeding-schedule tools expires in 75 days; one developer calls it unusable, and the other says it works until the last day.

Which of them is right depends on the certificate option chosen for the MCP tunnel in Claude Enterprise. Any certificate authority (CA) that they provide must be within its validity period, whichever option applies. Only **Your own CA** adds the stricter rule that more than 90 days must remain. Under that option, 75 days is too few, and they need a replacement CA; ECDSA P-384 is the recommendation for a new one. Under **Your own server certificate**, the 90-day row does not apply, so the root meets the validity requirement as long as it has not expired.